An organization's skill activity reaches Anthropic Rust SDK code as `Page<BetaAnalyticsSkillActivity>`, from `GET /v1/organizations/analytics/skills`; the beta call is `client.beta().organization().analytics().skills().list(SkillListParams)`. That differs from `client.skills().list(SkillListParams)`, which calls `GET /v1/skills` and returns `Page<Skill>`. Artifact activity arrives as `Page<BetaAnalyticsArtifactActivity>`, from `GET /v1/organizations/analytics/artifacts`, through the beta call `client.beta().organization().analytics().artifacts().list(ArtifactListParams)`.

```rust
// skill_params: SkillListParams -> Page<BetaAnalyticsSkillActivity>
client.beta().organization().analytics().skills().list(skill_params).await
```